Looking up companies is only half of Rafael's job. As a revenue operations specialist at a commercial insurance broker, he also deals with account lists, outreach messages and reports, and he asks whether a business data add-on for Claude has anything named for those chores.

The D&B Hoovers connector for Claude does. Its Claude marketplace listing includes two list tools, `ListReadTool` and `ListWriteTool`, as well as `EmailGenerationTool` and `ReportingTool`. They sit among the 24 tools of the connector, alongside search tools such as `CompanySearchTool` and `ContactSearchTool`. Revenue operations is also one of the kinds of work that the listing says D&B Hoovers is built for. Rafael can cite these four tool names when he briefs his team on what the connector offers.